**I found where to set a spend limit for my workspace in the Claude Console, but there's no rate limit beside it. Do workspaces only get spend limits?**

Workspaces on Claude Platform can have both spend limits and rate limits. You don't see them together because the Claude Console puts them on different pages: one for a workspace's spend limits and another for its rate limits. If you want both kinds of limit on a workspace, visit each page and configure them separately. The step-by-step instructions are in the Claude Platform docs under "Setting workspace limits."